A trailing slash is the only difference between two identity provider settings that browser sign-in needs on a self-hosted Claude Managed Agents server. For a server at `cma.example.com`, the form without the slash, `https://cma.example.com`, is the origin to allow for cross-origin (CORS) requests. The form with it, `https://cma.example.com/`, goes on the terminal-login application as its second redirect URI, as part of setting up sign-in for the server's console.